Teammates who open a deck or doc that a colleague made in Claude can read the work and the comments on it, but they cannot see the chat in which the colleague asked Claude to build it. All of them land on one page, and Claude hosts it. That is how a Claude artifact behaves once its creator has shared it.